**`server/discover` requirements for Claude file transfers**

`server/discover` is the request whose response advertises the experimental `io.modelcontextprotocol/files` extension to Claude. An MCP server answers it well within two seconds, and every instance of the server answers in the same way. All accounts get the same response, with one exception: a server that turns on MCP revision 2026-07-28 account by account. Such a server responds to accounts that lack the revision with error `-32022`, sent as a JSON body with HTTP status `400`. The error's `data.supported` lists the revisions that those accounts can use.